A `tool_choice` object with `type`, `name` and `disable_parallel_tool_use` forces a specific custom tool in a Claude Messages API request. In a RAG (Retrieval-Augmented Generation) flow whose tool returns citable `search_result` blocks, pointing it at the search tool makes retrieval run every time. This Anthropic Python SDK example uses claude-opus-5, and `knowledge_base_tool` defines a tool named `search_knowledge_base`.

```python
response = client.messages.create(
    model="claude-opus-5",
    max_tokens=1024,
    tools=[knowledge_base_tool],
    tool_choice={
        "type": "tool",
        "name": "search_knowledge_base",
        "disable_parallel_tool_use": True,
    },
    messages=messages,
)
```